Ten minutes seems too short to the developer of a subtitle-translation batch job on an Azure VM. The job runs for three hours, and the Claude API configuration he inherited contains `"token_lifetime_seconds": 600`. He suspects that it conflicts with his day-long Microsoft Entra token and will cut the job off.

Two different tokens are involved in Workload Identity Federation. The workload presents an Entra token and receives an Anthropic access token in exchange. The federation rule's `token_lifetime_seconds` sets how long that Anthropic access token lasts; it is not the lifetime of the Entra token. The accepted Entra token lifetime is a separate setting, `max_jwt_lifetime_seconds` on the federation issuer, which managed identity workloads set to `86400`.

The Anthropic SDK refreshes the access token on its own, so the three-hour job needs no refresh code.